Having just found a slide-making plugin for Claude, a high school geography teacher wants to know what he has to supply and in what order things happen. He has a lesson on river deltas coming up and nothing prepared except the subject.

The plugin is SlidesGPT, and its listing in the Claude marketplace describes three steps. First, the user names a topic that the presentation should be about. Next, SlidesGPT generates the presentation slides. Finally, the user can export them to PowerPoint.

For the teacher, the subject is exactly what the first step asks for. He names river deltas as the topic, and generating the slides is then SlidesGPT's part of the work. The last step is his again: once the slides exist, he can export them to PowerPoint for the lesson.